Gustavo runs Claude Code with the sandbox on. Beside his project sits a folder of hand-tuned test fixtures that build scripts sometimes need, and he wants to decide for himself when commands get into it. His workaround was to move the folder away before each session and bring it back when a task called for it.

The setting `sandbox.filesystem.ask` fits this need. Claude Code 2.1.354 added it on December 21, 2026. It lists paths that sandboxed commands can't open until the user allows them on a prompt.

Gustavo puts the fixtures path in `sandbox.filesystem.ask` and leaves the folder where it is. A sandboxed command is kept out of that path until he approves the prompt, and he can allow access when a test run needs the files. The setting concerns commands running in the sandbox.